**Q: Switch spawn mode without restarting the Remote Control server?**

Yes, press `w` in the terminal where `claude remote-control` is running. While Claude Code's Remote Control server is in `same-dir` or `worktree` spawn mode, that key moves it to the other of the two: `same-dir` becomes `worktree`, and `worktree` becomes `same-dir`.

There is one prerequisite. Switching needs either a git repository or a `WorktreeCreate` hook.

Keep in mind that Claude Code remembers the mode you switch to as the saved mode for that project, even if you started the server with `--spawn same-dir` or `--spawn worktree`. If you only want a different mode once, pass `--spawn <mode>` when you start the server.